**All the transcript-type files in a Zoom cloud recording are VTT, correct? I was going to write a single parser.**

They aren't, so one VTT parser won't cover them. The AI Companion Integration guide in the Zoom plugin (Anthropic's knowledge-work-plugins repository) lists three transcript-related values of `file_type` in Zoom's Cloud Recording API, and their extensions differ. `TRANSCRIPT` is the full meeting transcript and can be VTT or JSON. `CC` holds closed captions and comes as VTT. `SUMMARY` is the AI-generated summary and comes as JSON. The guide's example code accordingly checks each file's `file_extension`, reading VTT as text and JSON as JSON.